**Legal research in Claude with the Clio plugin**

The Clio plugin, listed in the Claude marketplace, brings the legal intelligence of Vincent into Claude. Vincent is Clio's legal AI agent. The plugin gives access to Clio Library and Clio Docket and is meant for three kinds of work: researching the law, analyzing dockets and developing case strategy. Results come with citations back to the underlying sources.

Research runs at two levels. The first is direct search. Clio Library can be searched for case law, legislation and commentary, and any decision or statute can be read in full text. A lawyer who already knows roughly what to look for can work this way and read the authorities personally.

The second level is delegation. A harder question can be handed to Vincent, which makes its own research plan, reads the sources and sends back an answer with citations. The user stays involved while this happens. Claude shows the progress of the work, and before Vincent takes any step that needs approval, Claude asks the user.

Seven of the plugin's tools belong to research and citation work:

- `start_research`
- `search_legal_documents`
- `get_legal_document`
- `search_courts`
- `match_authority`
- `get_authority_match`
- `show_cited_authorities`

The two levels differ in who directs the inquiry. In direct search the conversation decides what to look up and what to read next, while in delegated research Vincent does the planning and returns a cited answer at the end.